The exempt misclassification flag in the termination-review skill of Anthropic's employment-legal plugin fires only when three conditions all hold. The employee works in a state with a high exempt salary threshold: CA, NY, WA, CO, AK, or another state listed as high-threshold under `## Wage & hour` in the plugin's CLAUDE.md. The employee is classified exempt, meaning salaried with no overtime. And the title contains "supervisor," "lead," "coordinator," "analyst," "administrator" or "specialist," matched case-insensitively, or is an equivalent-scope title that the practice profile flags as risky.